ChatPlace, an AI platform serving solo Instagram creators, felt that AI was failing those creators in two ways, and the first was voice. Its early experiments with models other than Claude produced responses that creators' audiences immediately read as robotic. Once that happened, the trust that paying customers and followers had in the creator eroded. As Anthropic's case study recounts, the ChatPlace team found that generic chatbot text was worse than no chatbot at all.